Switching to a sign-in that is an admin of the Claude Platform organization on your cloud account is one fix for a **Refresh** that leaves that organization unlinked in the Verification Portal. It fits the case where a different Verification Portal profile already manages the organization, and Anthropic support is the alternative. You can recognize the case by its wording: “The Claude Platform organization on this account is already managed under another Verification Portal profile”.